**Long-running and interactive processes in a Claude Code mod**

*`$.process.run` waits until the command exits, which is no good for me. I want output as it comes, and for another tool I need to send input too. Any options?*

The `$.process` namespace of the mods API (the `$` your hooks receive) has two more methods. `spawn` streams the output of a long-running command. `open` starts a process that you can both write to and read from, and it needs Claude Code v2.1.336 or later. It resolves with a `token` field, which you then hand to `send`, `read`, `signal`, `end`, and `close`:

```javascript
const { token } = await $.process.open({ argv: ['cat'] })
const output = await $.process.read({ token })
```

Choose `spawn` for following output and `open` for two-way exchange.